**Live monitoring through the Claude Code Analytics API?**

*Can I poll the Claude Code Analytics API every minute for a live usage panel with alerts?*

No, the Claude Code Analytics API cannot return real-time metrics. It provides daily aggregated metrics only: each request covers a single UTC day chosen with `starting_at`, and data newer than 1 hour is left out of responses. Polling more often won't turn it into a live feed.

For real-time monitoring, consider Claude Code's OpenTelemetry integration, described at https://code.claude.com/docs/en/monitoring-usage. That is also the option for custom metrics and alerting. The Analytics API is a better match for daily reports and dashboards, where it spares you the complexity of the OpenTelemetry integration.